**`headersHelper` output for the `websearch` server**

`headersHelper`, in the built-in `websearch` server entry of Claude Desktop on third-party (3P), names an executable that prints the auth header to stdout as a flat JSON object. The header depends on the entry's `provider` value.

For `brave`:

```json
{"X-Subscription-Token": "<key>"}
```

For `tavily`:

```json
{"Authorization": "Bearer <key>"}
```

For `exa`:

```json
{"x-api-key": "<key>"}
```

Keep the key out of the entry's `headers` object, which is meant for values that aren't secret.